**One rule and two route exceptions for the workspace ID**

An error is raised by a beta SDK client for Claude Models on Google Cloud (Anthropic managed) when two values are absent together: the workspace ID (a `wrkspc_` value, read from `ANTHROPIC_GOOGLE_CLOUD_WORKSPACE_ID`) and the base URL (`ANTHROPIC_GOOGLE_CLOUD_BASE_URL`). Either one prevents it. Two groups of routes have no need of the workspace ID: those for user profiles, at `/v1/user_profiles`, and those at organization level, with paths starting `/v1/organizations/`.